More capacity in exchange for more tokens and coordination is the trade a developer makes by spreading work over several agents with separate contexts, which Anthropic calls a multi-agent system. The alternative keeps one LLM, one context window and the full set of tools together. Many developers underestimate how much that simpler design can do when it is well built and properly equipped, Anthropic argues, so its article "Building multi-agent systems: When and how to use them" (January 23, 2026) makes the case for beginning with a single-agent system.